Before approving a new service in a shared AWS account, Daniel, the account's owner, wants to know exactly what the Claude apps gateway containers will be allowed to touch.

The gateway's Terraform module for ECS Fargate (`examples/gateway/aws/terraform` in anthropics/claude-code) creates two IAM roles, and both carry only least-privilege policy documents.

The task role may invoke Bedrock on the Anthropic model ARNs, an ARN being the identifier of an AWS resource. The execution role receives `secretsmanager:GetSecretValue` on exactly the three secrets that the module creates, listed by ARN, plus the AWS-managed ECS execution policy. Those secrets are named `gateway-postgres-url`, `gateway-jwt-secret` and `gateway-oidc-client-secret`.

Daniel can also rule out side effects on other teams: the inline policies are scoped to these two roles, so nothing else in the account is touched.